**`claude_code.feedback_survey` (Claude Code OpenTelemetry event)**

`claude_code.feedback_survey`, with `event.name` `"feedback_survey"`, is logged by Claude Code when a session quality survey is shown or answered. Its `event_type` attribute gives the survey lifecycle event; examples are `"appeared"`, `"responded"`, and `"transcript_prompt_appeared"`. Its `appearance_id` attribute is a unique ID that links the events emitted for one survey instance.